**Showing progress while Claude fills in a tool call**

An application that waits for a complete tool call has nothing to show while Claude writes a long argument, such as an article abstract. Receiving the arguments piece by piece as they are produced makes the interface feel more responsive. In the Claude API, this comes from turning on streaming for a request that also uses tools. The pieces of argument JSON then reach the application as stream events, although the default JSON validation holds them until each top-level key and its value are complete.